**Q: Alpha Vantage MCP Server is equities only, right? I'd need something else for copper, coffee or currency rates?**

That's mistaken. The Alpha Vantage MCP Server in the Claude marketplace supplies forex and currency exchange rates as well as global commodity prices. The commodities covered include gold, silver, oil, natural gas and agricultural goods. Several of its tools are named for individual commodities: `ALUMINUM`, `BRENT`, `COFFEE`, `COPPER` and `CORN`. There is also a tool called `ALL_COMMODITIES`. Copper, coffee and exchange rates are all within the server's scope alongside its stock data.